Kenji, a data analyst, starts a long skill in a Claude Code Desktop session and realizes he would like it out of the conversation while it works.

Claude Code 2.1.337 added "Run in background" for a running skill. The option is available in Desktop, cloud and Remote Control sessions, except on third-party providers. Kenji's session is a Desktop one and does not use a third-party provider, so he can choose it for the skill that is already running.

He also wrote a second skill whose steps he wants to follow as they happen. Setting `background: false` in that skill's frontmatter, the block of settings at the top of its file, keeps it in the conversation:

```yaml
---
background: false
---
```